`/bin/bash` is a runtime dependency of the SDK helpers that run self-hosted sandbox workers for Claude Managed Agents. It must exist at exactly that path, since `PATH` is not consulted for it. The TypeScript SDK has further requirements: Node.js 22+ and the `unzip` and `tar` programs on `PATH`. The Python and Go SDKs extract archives with their standard libraries.